**Starting one Claude chat without memory**

To have a single conversation with Claude that runs without memory, the choice has to be made up front, ahead of sending the opening message. If the conversation takes place in a project, it will neither draw on nor contribute to that project's memory. Standalone chats outside any project offer the same control. In both cases, the user opens the "+" menu and switches off "Memory."